Every morning, a data clerk who cleans up a factory's exports wonders whether the stored history keeps a tally of how many issues each day's data had. The claude-for-manufacturing plugin in Anthropic's claude-plugins-official repository keeps one. Its pulse day record, a row per site per production day written by `morning-plant-pulse`, has a required integer field called `data_problems_count`. The value is the count from the numbered data-problems table, and it covers classes 1–5 and 8. Both sample days in the contract show the same figure:

```yaml
data_problems_count: 6
```

The field holds only the number. Like every other field on the record, it is written by the producer at emit time, from the report that it has just computed, and no reader adds to it later.